Obeying the fortieth instruction in a long document as faithfully as the first is the requirement for putting legal drafting rules in plain English rather than code, according to Emre Yamangil of EvenUp. He reported that Claude met it. The context is EvenUp's AI Drafts product for personal injury firms, where the state-by-state rules and conventions are written as prose and Claude Sonnet drafts each section by them.